For Android work with the Zoom Video SDK, a nine-step reading order starts with `android.md` and moves to concepts, first the lifecycle workflow and then the architecture. An example of the session-join pattern comes fourth and high-level scenarios fifth. Three reference files follow, covering an Android reference map, environment variables, and versioning and compatibility, and troubleshooting of common issues closes the sequence. This order is the "Start Here" list of `zoom-video-sdk-android`, a skill in the partner-built Zoom plugin within Anthropic's `knowledge-work-plugins` GitHub repository.